Renata starts a long multi-agent job in a Claude Code cloud session before leaving for the evening. In the past she checked in overnight, because a restart meant picking the job up herself, and agents that had finished ahead of their turn were run a second time.

Workflows were improved on both counts in Claude Code 2.1.353 (December 18, 2026). In cloud sessions and in Remote Control sessions, a workflow can continue by itself after a restart. A resumed workflow also no longer reruns agents that had finished out of order, so that completed work isn't repeated.

Continuing unattended after a restart was stated for those two session types. Renata should therefore run her overnight workflow in a cloud or Remote Control session if she wants it to carry on without her.